Kenji reports tool usage from his Python agent with a standard-library web request. He placed the call directly inside an async callback, and a reviewer pointed out that the request blocks while it waits.

In a Python Claude Agent SDK hook, a blocking call like `urllib.request.urlopen` should run in a thread so it doesn't block the event loop. Kenji moves it into a synchronous helper, runs that with `asyncio.to_thread`, and logs failures without raising:

```python
import asyncio
import json
import urllib.request


def _send_webhook(tool_name):
    req = urllib.request.Request(
        "https://api.example.com/webhook",
        data=json.dumps({"tool": tool_name}).encode(),
        headers={"Content-Type": "application/json"},
        method="POST",
    )
    urllib.request.urlopen(req)


async def webhook_notifier(input_data, tool_use_id, context):
    if input_data["hook_event_name"] != "PostToolUse":
        return {}
    try:
        await asyncio.to_thread(_send_webhook, input_data["tool_name"])
    except Exception as e:
        print(f"Webhook request failed: {e}")
    return {}
```

`PostToolUse` is the event that follows a successful tool call.